A museum guide app displays answers about exhibit texts as they are generated, and its developer must decide which phrase each incoming reference belongs under.

When citations are streamed from the Claude Messages API, the `index` on each event settles it. A citation travels in a `content_block_delta` event with the same `index` as the `text_delta` fragments of its block, between that block's start and stop events:

```sse
event: content_block_start
data: {"type": "content_block_start", "index": 0, ...}

event: content_block_delta
data: {"type": "content_block_delta", "index": 0,
       "delta": {"type": "text_delta", "text": "According to..."}}

event: content_block_delta
data: {"type": "content_block_delta", "index": 0,
       "delta": {"type": "citations_delta",
                 "citation": {"type": "char_location",
                              "cited_text": "...",
                              "document_index": 0, ...}}}

event: content_block_stop
data: {"type": "content_block_stop", "index": 0}
```

The app can keep text and citations per `index` and finalize the footnote at `content_block_stop`. The outer `index` identifies the response block, while `document_index` inside `citation` identifies the exhibit text.